"Not prompt-addressable" describes a model failure mode that editing the prompt cannot fix. The term comes up in eval-driven cost-reduction work on Claude apps, at the step where the prompt is hillclimbed (improved through repeated edit-and-measure rounds) on a model that has already been chosen. In one measured case, a newer model had a failure mode that turned out not to be prompt-addressable at all. That is a single recorded observation, and results should always be re-measured on the app's own eval.